Hoping to cut the bill for a sports-statistics research agent, a developer switched on every cost-related setting for all conversations and also dialed down how much work the main model puts in. Quick score lookups and season-long analyses now share one configuration.

Two settings on the Claude advisor tool (beta, header `advisor-tool-2026-03-01`) need more care. This tool lets an executor model consult a stronger advisor model mid-generation.

The first is `caching`. Enable it only for conversations expected to make three or more advisor calls. A long analysis that consults repeatedly qualifies, while a lookup with one or two consults should leave it off.

The second is effort. A lower effort level can make the executor call the advisor less often. The developer should run the agent's real tasks on the chosen models at several effort levels, both with the advisor and without it, and compare the results.